**The Claude Code Migration Kit: process, state and stopping points**

Anthropic's Claude Code Migration Kit (GitHub repository anthropics/code-migration-kit-with-claude-code) includes a CLAUDE.md file that serves as the operating manual for Claude Code sessions, whether they run inside the kit or inside a repository that has adopted it. The manual describes moving a codebase from one language to another in six steps: create the map and the rules, stress-test the rules, translate everything, compile, run it, and match behavior. Prompts in the `prompts/` directory run these steps, and Claude is told not to improvise a different process when a prompt already exists for the step.

Two standing rules determine how a migration pauses and resumes. The first places work queues on disk. A unit of work is done when its output file exists at the path the naming rules dictate, and an orchestrator's memory of finishing it never counts. If Claude notices that it is tracking state in conversation, it should stop and write a manifest instead, using `scripts/queue_runner.mjs`.

The second rule concerns sign-off gates, the points where a prompt says "stop and show me" or "no fan-out until I sign off." A gate ends the phase. Claude returns the evidence and exits, and it does not continue on inferred approval. The human re-invokes the next phase, and because the queues are on disk, resuming is free.

Gates also leave records. Every prompt adds one line per gate to `migration/cost-log.tsv`, and the deviation log, a section of `migration/RULEBOOK.md`, is written at gates. The Step 2 stress-test report goes in `migration/stress-test/`. When the migration's artifact paths do not exist yet, the migration has not started, and Claude should run `prompts/00-feasibility.md` first and stop at its verdict.